A solo planner named Daniel hears from a peer that Claude now has a package made for people who advise clients on money, with links to tools like Addepar and Envestnet. He opens his laptop that evening and realizes that he has no idea where to look for it.

The package is Claude for Financial Advisors, and it is a plugin. Anthropic says to find it in Cowork's plugin browser, so Daniel should go to Cowork, open the plugin browser there, and look for the plugin by that name. What he will find bundles advisor skills, covering work such as meeting prep and estate and tax briefs, with new connectors to portfolio platforms, CRMs and planning tools. Addepar and Envestnet are both among the named connectors.